**Briefing: sending, controlling and measuring Poptin campaigns**

This briefing describes how Email Campaigns - Automations.app, a Claude marketplace plugin of AI agent skills for Poptin, treats the delivery of a campaign and the study of its results.

*Before delivery.* The plugin's listing says that it covers checking sender readiness, personalizing safely and sending a test. Scheduling is covered too, on a stated condition: it happens with explicit approval.

*Controlling an existing campaign.* Four actions fall to the skill `control-poptin-campaign-delivery`: inspecting, pausing, resuming and deleting. The skill is meant to perform them "without confusing the campaign's state or continuing delivery by accident."

*Reading the results.* The listing includes comparing campaign analytics among the plugin's tasks, and `analyze-poptin-campaign-performance` is the skill for such comparisons. It sets campaigns' opens, clicks, delivery, bounce and opt-out metrics side by side. The comparison extends to link breakdowns and to engagement timing.

*Using engagement for audiences.* Campaign engagement is also one of the inputs to `build-poptin-email-segment`, which creates or updates reusable Poptin segments, meaning groups of contacts chosen by criteria. Its other inputs are verified contact properties, tags and purchase behavior.

*Further coverage.* The listing names two more tasks within the plugin's scope: designing A/B tests, in which versions of a campaign are compared, and using Poptin's documented REST API.